**Troubleshooting: a Claude classifier whose accuracy is unknown or too low**

**Situation.** You wrote a prompt that asks Claude to label support tickets, and you either cannot say how well it performs or suspect that it performs poorly. The Claude Cookbook guide "Classification with Claude" (May 19, 2024), a Python project that uses `claude-haiku-5-5` to sort insurance tickets into 10 categories, supplies a structure to check against. It divides the work into data preparation, prompt engineering, implementing retrieval-augmented generation (RAG), and testing and evaluation. Look for the step that you skipped.

**There is nothing to measure against.** Data preparation is incomplete. It covers two datasets: training data for building the classifier and test data for assessing its performance.

**Test data exists, but no score does.** Add the evaluation step. Loop over the test queries, call the classification function on each, and set the predicted category beside the expected category. Analyzing those results tells you how effective the system is and which areas need work.

**The prompt has only the ticket text.** Revisit prompt engineering. The guide's template holds the user query, the class definitions and relevant examples.

**The prompt has definitions but no examples.** Implement RAG. Keep embeddings of the labeled training data in a vector database, and use similarity search to find the examples most relevant to each query. The guide adds these examples to give the model more context and to raise accuracy.

**After a fix.** Run the evaluation again on the test data. The guide improves its classifier progressively, from 70% to 95%+, by combining prompt engineering, RAG and chain-of-thought reasoning.